**Decision guide: knowing when Claude Code needs your attention**

The way to get an audible alert from Claude Code depends on whether you run screen reader mode, its opt-in plain-text interface for screen readers such as VoiceOver and NVDA.

**If screen reader mode is on,** the terminal bell is part of the mode. Three events trigger it: Claude completes a reply, a prompt or dialog such as a permission prompt waits for an answer, or a tool finishes after running for more than 5 seconds.

**If screen reader mode is off** and you want a similar bell when Claude is waiting on you, set `preferredNotifChannel` in your settings file:

```json
{
  "preferredNotifChannel": "terminal_bell"
}
```

**If the screen reader mode bell is unwanted,** change the bell setting in your terminal application. The sound is the terminal's standard alert.

**Once the bell has rung in screen reader mode,** the label at the start of each transcript message tells you what kind of message it is:

* `Permission Required:` means a permission prompt is waiting for your answer.
* `tool error:` marks a tool that failed.
* `error:` marks an error in the conversation itself, such as a failed API request.
* `warning:` introduces a warning from Claude Code, such as a switch to a fallback model.

One further label, `Cost:`, heads the session cost summary. It appears when Claude Code exits, and only if your account shows costs. Costs are not announced per turn.